The Compliance API has four scopes that an Enterprise Admin API key can hold: `read:compliance_activities`, `read:compliance_user_data`, `delete:compliance_user_data` and `read:compliance_org_data`. The first of them, `read:compliance_activities`, reads the Activity Feed. All four share one condition: they work only while the Compliance API is on.